# Decision guide: which target and value to write for a Plugin in Claude Enterprise

The Set Plugin Installation Setting endpoint of the Claude Plugins API (`POST /v1/organizations/plugins/{plugin_id}/installation_settings/{target}`) needs a few decisions before each call. It is limited to Claude Enterprise organizations; Claude Platform (Claude Console) organizations and organizations with HIPAA readiness enabled cannot call it.

**Who owns the Plugin?** If the organization owns it, continue. If a member owns it, this endpoint is the wrong tool: member-owned Plugins use shares in place of installation settings, and the call returns 404.

**Who is the setting for?** One RBAC Group calls for that group's ID (prefix `rbac_group_`) as `target`. The whole organization calls for the literal `organization`.

**Should the Plugin keep inheriting its marketplace's default?** If so, do not write the `organization` target. Any write to it stops the inheritance, and this holds even when the value sent matches the default exactly.

**Which value?** The body parameter `installation_preference` must be `required`, `auto_install`, `available` or `not_available`.

**Will the write have any effect?** The answer turns on whether the target holds the value as its own or the Plugin merely inherits it.

| Situation | Result of the write |
|---|---|
| The target already holds the same value of its own | Nothing changes |
| The target holds a different value of its own | The setting changes to the new value |
| `organization` is written with a value equal to the inherited marketplace default | The Plugin stops inheriting that default |